The components of a Claude plugin act in different ways, which is worth knowing before adding one in claude.ai or the Claude desktop app. Its skills and commands are instructions that Claude follows. Its connectors reach outside services using the account the user connects. Some parts go further and run code: agents and hooks, a local connector (a program that runs on a machine), and a mod (code that runs inside Claude Code).